**I'm new to Claude Managed Agents. When I get a webhook saying a session is idle, does it include the whole session, or at least enough to know which one it is?**

It identifies the session but does not contain it. For a session event such as `session.status_idled`, the `data` object inside the webhook envelope holds five fields:

```json
{
  "type": "session.status_idled",
  "id": "session_01XYZ...",
  "session_id": "session_01XYZ...",
  "organization_id": "8a3d2f1e-...",
  "workspace_id": "c7b0e4d9-..."
}
```

Here `type` names the event kind, `session_id` points to the session, and `organization_id` and `workspace_id` give the organization and workspace. The `id` field repeats the session ID in this example, but it is deprecated, so read `session_id`. For the session's current state, make a follow-up call, which in the Python SDK is the beta method `client.beta.sessions.retrieve(data.session_id)`.